Pasting identical guidance into one Claude conversation after another is a sign that a prompt is doing a job it was not meant for. Prompts operate at the level of a single conversation and fit tasks that come up once. When the guidance recurs, the better fit is Agent Skills, which are packaged instructions that get loaded on demand and remove the need for that repetition.